**Three Sonnet guides, side by side**

*Sonnet 5, 5.5, 5.6. What does each prompting guide focus on? Short version please.*

- **Claude Sonnet 5** differs from Claude Sonnet 4.6 in areas including response length, tool use triggering, literal instruction following, and design and frontend defaults.
- **Claude Sonnet 5.5** differs from Claude Sonnet 5 in areas such as initiative and scope, running without up-front thinking, JSON output on reasoning tasks, tool use in chat, tool-call handling and complex visual inputs.
- **Claude Sonnet 5.6** has a guide covering reducing thinking, unrequested changes, research and long agent tasks, computer use, progress updates and reports, system prompt rules and formatting instructions.

All three guides also address effort, and the 5.5 and 5.6 guides address safeguard refusals.